Dynamic filtering is a behavior of the Claude API's web search and web fetch tools, and code execution powers it. Claude filters the results inside the code execution environment, so the filtering is done before anything reaches the context window. Whenever dynamic filtering runs, the API automatically provisions the code execution that the request needs. The developer does not add the code execution tool to the request for this purpose.